**Q: A machine just went down. What does the breakdown-diagnosis skill in Claude for Manufacturing want from me first?**

It starts by capturing the event, which means four things: the asset, the time it went down, the symptom as you describe it, and any fault codes the machine is showing. This is Step 1 of the workflow in the breakdown-diagnosis skill, part of Anthropic's Claude for Manufacturing plugin.

You do not need a theory about the cause. The skill tells Claude to take the technician's own words and not to translate a symptom into a cause at capture. What you report seeing is recorded as you said it, and candidate causes are ranked later, in Step 6, after the sensor data, maintenance history, photos and manual have been read.